**Context editing and token counting**

Context editing is a Messages API feature that clears selected content from the conversation history as that history grows. Old tool results and old thinking blocks are examples of the content it can clear. Token counting is a Claude Platform feature that counts the tokens in a message before the message is sent to Claude. The first changes what stays in a conversation, and the second reports the size of a message ahead of time.